Honesty about scope is one of the things that the connector neutrality rule of Anthropic's small-business plugin does not change. The rule forbids ranking vendors of the same category, but a skill built for one country's tax regime still says so, and the rule points to `shared/currency-and-locale.md` on this. It classes such a disclosure as "a scope statement, not a vendor ranking."